Timing separates two tools that Claude Enterprise compliance teams use. One tool sits in the request path, after a request leaves the client and before the model runs, so a request denied there never reaches the model. This inline tool is Inference hooks, in which the organization's own HTTPS security server, or its vendor's, returns an allow or deny verdict. The other tool comes into play once the activity has happened and supplies records for audit and export. That after-the-fact tool is the Compliance API.